"How to integrate APIs seamlessly," Anthropic's article of October 27, 2025, contrasts a vague task with a specific one to show what a team gets from having Claude review an API specification. The vague version is "implement error handling." The specific replacement is "add exponential backoff for 429 responses with jitter to prevent thundering herd." A 429 response signals rate limiting, jitter is random variation in retry delays, and a thundering herd is many clients retrying at once.